A two-person studio with a tight monthly budget makes a crossword-hint app on the Claude API. They want quicker hints but hesitate to let an assistant investigate, fearing that it will fire off hundreds of paid test calls before they notice.

In the `/claude-api latency-optimize` workflow, the default for any spend is always "nothing billed". Other open decisions are handled differently: the workflow states a default and starts, so reading code, fetching documentation and profiling don't wait on an answer. Money is the exception, and billed runs need a yes.

The request for approval comes after the studio answers the questions about restrictions, such as whether cost per task can go up. It is priced on those answers and ends the turn. If the studio names a budget, that budget covers every run inside it and nothing beyond it.